**Q: If I stop oncall-kit setup halfway and return next week, how does Claude work out where we left off?**

The `oncall-setup` skill in Anthropic's oncall-kit repository has Claude read the current phase from what exists on disk:

- No `STACK.md` (the file mapping capabilities to connected tools) means Phase 0, Discover.
- `STACK.md` exists but there are no draft reference files: Phase 1, Mine.
- Drafts exist and `ONCALL.md` still has unfilled `{{...}}` policy blanks: Phase 2, Interview.
- `ONCALL.md` is complete but `eval/replay-results.md` is missing: Phase 3, Validate.
- The replay passed and the routines are not yet installed: Phase 4, Install.

For example, a repo holding `STACK.md` and no draft references resumes at Mine.